**One wildcard adds references, another pastes contents**

Two lines in a Claude API agent file can look alike and produce different results when `ant apply` (`ant` CLI 1.30.0 or later) reads them. One yields references to skill resources and ignores non-skill matches like a README. The other copies definitions out of YAML or JSON files into the agent's tool list, at the spot where the line appears. The field decides: `../skills/*` under `skills` does the first, and `./tools/*.json` under `tools` does the second. Either pattern causes an error if it matches nothing.